**Parent of `anthropic.session.turn` when a request starts the turn**

An `anthropic.session.turn` span, the Claude API's OpenTelemetry record of a Managed Agents turn, takes as parent the span of the request that started it. A session created with `initial_events` makes the parent `anthropic.sessions.create`. A sent event such as `user.message` makes it `anthropic.sessions.events.send`, and if the turn reads several messages, the parent is the span for the first message's request. A request that raises or removes the session budget makes it `anthropic.sessions.update`.